**Web search, web fetch and Claude usage limits**

Web search looks up current information on the internet, and web fetch retrieves the full content of a page from a specific URL when "Web search" is toggled on. In the Claude apps, use of either one counts toward the user's usage limits. On free Claude accounts, where limits reset every five hours, giving Claude a direct link to a long article loads the entire text into the context window, which can consume a significant portion of the limit.